For years a prosthetics supplier has processed fitting notes with Claude in one workspace. The notes contain protected health information (PHI), the workspace has Legacy Zero Data Retention (ZDR), and the supplier's Business Associate Agreement (BAA) coverage depends on it. Now a developer wants safeguards for an unrelated supplier-quote comparer.

Enterprise Frontier Safeguards (EFS), in beta on Claude Platform, fits the quote comparer, but it goes in a new organization. The fitting notes stay in the Legacy ZDR workspace, inside an organization that doesn't carry the no-PHI record, which is Anthropic's record that an organization was confirmed as not processing PHI.

Timing matters: the supplier talks to its Anthropic account team about the new organization first, and accepts the EFS terms only afterward.